By default, two Claude API requests that use the code execution tool run in two different sandboxes, since every request starts a new container. When a follow-up request should continue in the environment of an earlier one, the developer sends back that earlier response's container ID, found as `id` in the top-level `container` object. This practice is called container reuse.